**Writing a network ceiling for NVIDIA OpenShell sandboxes**

In the `openshell-policy` quickstart of anthropics/claude-quickstarts, a ceiling is a signed file stating the most network access that any session of one kind of Claude Managed Agent may hold. OpenShell's prover compares sandbox policies against it, so the quickstart advises writing it in a form the prover can compare. That means exact binaries, exact hosts, `protocol: rest` with `enforcement: enforce`, and explicit methods and paths wherever a host serves more than the agent needs.

Each allowed host is also an exit for data. The preset `access: read-only` permits the methods GET, HEAD and OPTIONS on every path, yet a query string, a header or a GET body can still carry data to whoever runs that host. WebSockets go further: after a server answers 101, OpenShell relays bytes in both directions with no more checks. A host that offers an upgrade should be left out unless the author accepts that.

A hostname does not identify a tenant either. Allowing `github.com` or an object store allows every account on it, and one of those may belong to an attacker who supplies its credentials in the prompt. The quickstart's remedy is to pin paths to your own organization, as in `/repos/<org>/**`, and to allow write methods on a shared host only beneath such a path.

Binaries need the same care. An OpenShell rule applies to the programs it lists and to every program those programs start. A shell or an interpreter should therefore never be listed unless the task is that program. Listed binaries should sit under read-only paths and never under `/workspace` or `/tmp`, where a binary is whatever the agent chooses to put there.